# How to get a difficult PDF into Claude Code

Attaching a whole PDF works in Claude Code only within limits of 100 pages and 20MB, and only when the file is valid and not password protected. These steps cover the cases where an attachment is refused.

**1. Identify the message.** In non-interactive mode the three errors look like this:

```text
PDF too large (max 100 pages, 20MB). Try reading the file a different way (e.g., extract text with pdftotext).
PDF is password protected. Try using a CLI tool to extract or convert the PDF.
The PDF file was not valid. Try converting it to text first (e.g., pdftotext).
```

An interactive session words the ending differently and prompts you to double press Esc and try again.

**2. Repair a locked or invalid file.** Remove the password, or export the document again from the application that produced it, and retry.

**3. Take an oversized file in another way.** Either ask Claude to read a range of pages with its Read tool, or extract the text with a utility such as `pdftotext` and refer to the resulting file by its path.

**4. Install the renderer if a page-range read fails.** The Read tool depends on a program called `pdftoppm` to render pages for these reads. Without it, the read stops with `pdftoppm is not installed`. The program comes with poppler-utils, so run whichever command fits your system:

```bash
brew install poppler
```

```bash
apt-get install poppler-utils
```

On a platform where neither command applies, install a poppler build that places `pdftoppm` on your `PATH`. Then ask Claude for the page range again.